Every September a university systems administrator has to set up Zoom accounts for new lecturers and remove those of departing ones. He is automating the work and needs a permission meant for managing other people.

The Zoom plugin in anthropics/knowledge-work-plugins carries a reference of Zoom's classic OAuth scopes, which are the named permissions an app requests. It describes `user:write:admin` as "View users information and manage users". The scope lists the same 31 APIs as `user:write`, including Create users, Delete a user, Update a user's password and Revoke a user's SSO token. Comparing the API lists will therefore not tell the two apart; the descriptions do. `user:write` reads "View and manage your user information", whereas the admin form speaks of managing users, which is what his onboarding and offboarding job involves.